Priya runs IT for a logistics company and keeps a spreadsheet of the tool servers her organization has connected to Claude. Whenever one starts acting differently, she messages the other admins to ask whether anyone edited it.

Anthropic's Compliance API answers that directly. Its activity feed records an `mcp_server_updated` activity (the `McpServerUpdated` object) when an MCP (Model Context Protocol) server's configuration is updated. She can filter the feed to that type:

```
GET /v1/compliance/activities?activity_types[]=mcp_server_updated
```

Each record carries `actor`, `mcp_server_id` and `mcp_server_name`, so she sees who made the edit and to which server. Optional fields are `id`, `attestations` (an array of objects), `created_at`, `organization_id` and `organization_uuid`. A page can hold fewer than `limit` activities while `has_more` is `true`, so she keeps paging until `has_more` is `false`.